**Q: How does an MCP server stay broken for over a month without anyone noticing? I heard that happened in a Twilio project.**

It happened in the Feature Factory, the development system that Twilio's Michael Carpenter built with Claude Code. Its MCP server, which wrapped every Twilio API he could get his hands on, was broken for 35 days and had been failing silently since the day it was configured.

By Carpenter's account in Anthropic's customer Q&A, Claude Code would spawn the server process, get EOF (end of file), and quietly move on with no error or warning. That meant thirty-five sessions of building and testing without the tool infrastructure the whole system was designed around. When he finally found the fix, it was 53 lines of TypeScript.